Every morning a bakery's production planner, running on `claude-fable-5-1`, should get a strategy from a second model before it assigns oven slots. The developer tried to make that call mandatory through a request setting, and the model rejected the setting.

The second model comes from the Claude API advisor tool (beta `advisor-tool-2026-03-01`), and the rejected setting was a forced `tool_choice`. Eight executors (the request's `model`) reject forced `tool_choice`: Claude Opus 5.6, Opus 5.5, Sonnet 5.6, Sonnet 5.5, Fable 5.1, Mythos 5.1, Fable 5.2 and Mythos 5.2. With any of them, the prompt has to nudge the advisor call:

```json
{
  "model": "claude-fable-5-1",
  "tools": [
    {"type": "advisor_20260301", "name": "advisor", "model": "claude-fable-5-2"}
  ],
  "messages": [
    {"role": "user", "content": "Consult the advisor first, then assign today's oven slots."}
  ]
}
```

An `advisor_tool_result` block in the response reports the outcome of the consultation.